**Can we keep Design and Slides but drop the brand templates feature?**

*Our team uses Claude Desktop on third-party (3P) for slide decks and wireframes. I manage the MDM profile. Is there a way to switch off only the brand templates part?*

Yes. Those brand and style templates are called design systems, and they have their own key. Set `artifactsDesignSystemsEnabled` to `false` and leave Design and Slides on:

```json
{
  "artifactsEnabled": true,
  "artifactsDesignEnabled": true,
  "artifactsSlidesEnabled": true,
  "artifactsDesignSystemsEnabled": false
}
```

With this configuration, users can still ask Claude for designs and decks. Check your device versions first, because `artifactsDesignSystemsEnabled` requires Claude Desktop 19.9903.0 or later.